Some of the findings an oncology fellow needs for his review were presented at a professional meeting, and others appeared in journals. He wants to know whether Claude can reach both through one collection. In the Amass Connector, a life sciences connector in the Claude marketplace, that collection is BioMedCore, one of six data collections that Amass calls Cores. According to the Amass listing, BioMedCore holds 43M+ records of two kinds: peer-reviewed publications from PubMed/PMC, and conference abstracts from society meetings. Journal papers and meeting abstracts therefore sit in the same Core. The connector's tools for it are `search_amass_biomedcore_records`, for searching, and `get_amass_biomedcore_record`, for retrieving a record.